A freelance developer has taken on a Mac app for a music school that wants live video lessons inside its own window. She knows which pieces she needs, but she is unsure what order to build them in, from the first launch to the end of a call.

The Zoom plugin covers this. It is a partner-built Claude plugin in Anthropic's knowledge-work-plugins repository on GitHub, made for planning, building and debugging Zoom integrations. Among its skills is video-sdk, and that skill includes a page titled macOS Lifecycle Workflow, which lays out the order of steps for a Zoom Video SDK app on macOS. The page lives at:

```
partner-built/zoom-plugin/skills/video-sdk/macos/concepts/lifecycle-workflow.md
```

It gives the order twice: once as a flowchart running from fetching a token to cleanup, and once as a numbered operational sequence of six steps.